**I heard the BioKEA project shown at Code with Claude was basically just a data analysis dashboard. Is that right?**

No, dashboards were only one of four parts. According to the description of the Code with Claude session "Claude can code, experts still matter: building BioKEA's biodiversity stack," the biodiversity discovery stack included a sample-to-publication pipeline, analysis dashboards, citizen science games and internal tools. BioKEA's scientist-founder built all of this with Claude as the primary coding partner. The analysis dashboards you heard about were real, but the description lists them alongside the pipeline running from sample to publication, the games for citizen science and the tooling for internal use.